**I've run plenty of HR matters, but this one concerns a senior executive and a possible conflict of interest. What sources does the employment-legal plugin line up for that?**

The internal-investigation skill in Anthropic's claude-for-legal employment-legal plugin has a separate executive misconduct checklist. It starts with the subject interview, then board and compensation committee records (relevant resolutions, minutes, approvals), the employment agreement and any amendments, and equity records covering grants, exercises and vesting. Expense reports with approval records and email or messaging review of the subject and relevant counterparties come next.

For conflicts, it lists conflict of interest disclosures "(or absence thereof)" and outside business activity records. Witness interviews reach direct reports, peers and board members, and the checklist asks for prior complaints or concerns raised about the subject. It ends with Upjohn warning documentation.